**Static content's finished for our Claude customer service chatbot: company background, coverage details, hours. Can I ship, or is there a standard next step before testing?**

Add sample conversations first. Anthropic's recommendation for a Claude support prompt is to follow the static content (fixed company and product information) with at least 4–5 sample interactions that show "good" behavior. Treat that number as a floor. The samples exist to guide Claude's responses, so each one should represent your ideal customer interaction, from the way the customer asks to the way you want the reply to close. They can also include guardrails and tool calls. Anthropic's Python car insurance example, built around a fictional Acme Insurance assistant, uses five samples: an unoffered product, business hours, car insurance, electric car insurance and a quote request.